**String on the way in, text block on the way back**

*My first Claude API request sent the user's content as the plain string "List the open tickets". My replay code wraps it in a single text block and trims a trailing newline. Have I edited history?*

As far as preserved thinking is concerned, you haven't. Its prefix check, which confirms that the conversation before a replayed thinking block is unchanged, treats these forms as equivalent:

- plain string content and a single text block holding the same text
- a text block with or without leading or trailing whitespace
- content with or without whitespace-only text blocks

The allowance goes only that far. The string equivalence is for a single text block of the same text, and the whitespace rule concerns the edges of a block.